**Q: Imported my memory into Claude an hour ago and nothing looks different. A colleague elsewhere said theirs showed up almost right away. Is mine broken?**

Timing depends on which memory experience your account uses. In Claude's legacy memory experience, updated memory appears within 24 hours once an import is complete, so an hour is still inside the window. In the new experience, it shows up shortly after the import.

You're on legacy, which a small number of Team and Enterprise organizations still use, if you see **Memory** in **Settings > Capabilities** or a **Generate memory from chat history** setting in the updated Settings layout. Memory imports are experimental, so some memories may not be incorporated even after the wait.